Retrieving a contact or a user from Claude takes one tool each in a customer support integration listed in the Claude Marketplace: `get_contact` for contacts and `get_user` for users. Accounts have three tools in the same integration, with `search_accounts` for searching, `get_account` for retrieving, and `update_account` for updating. All five are part of the Pylon integration, which gives Claude access to Pylon's customer support platform and has ten tools in total.